If an Excel dashboard made by Claude seems to lack its color scales, frozen header rows, working formulas or chosen fonts, the cause may be where it is being viewed. Those details become visible once the .xlsx file is downloaded and opened, and a generated .pptx deck should likewise be opened for full design quality and faithful editing. What leaves them out is the in-chat file preview, which shows basic structure only.